For DCF (discounted cash flow) models, the `audit-xls` skill in the earnings-reviewer plugin of Anthropic's anthropics/financial-services repository lists five type-specific bugs to check at model scope. The discount rate may be applied to the wrong period (mid-year vs end-of-year). Terminal value may not be discounted back. WACC (weighted average cost of capital) may use book values instead of market values. Free cash flow may include interest expense when it should be unlevered. The tax shield may be double-counted.